The complete draft of a generated clinical trial protocol is found in `02_protocol_draft.md`, which, despite its `02_` prefix, is concatenated in Step 4. The protocol text is also held in three separate markdown files, one per writing step:

```
02_protocol_foundation.md     # Protocol sections 1-6 (Step 2)
03_protocol_intervention.md   # Protocol sections 7-8 (Step 3)
04_protocol_operations.md     # Protocol sections 9-12 (Step 4)
```

All four files are stored in the `waypoints/` directory that the clinical-trial-protocol-skill from Anthropic's Life Sciences Marketplace for Claude Code uses for its data.